**Troubleshooting: 404 and 400 from Get Connector Request (Claude API)**

`GET /v1/organizations/connector_requests/{directory_connector_id}` returns an organization's Connector Request, the combined requests its members made for one directory connector. Before debugging a call, check eligibility: the Connectors API is in beta for Claude Enterprise organizations, and it is unavailable to Claude Platform (Claude Console) organizations and to organizations with HIPAA readiness enabled.

**Symptom: HTTP 404.** Several different causes share this status.

- *Missing beta header.* Without `anthropic-beta: ce-connectors-2026-09-16`, the API answers as though the endpoint did not exist. Add the header to each request.
- *Nobody has asked.* If no current member of the organization has requested the connector, there is no Connector Request to return.
- *The target organization is out of reach for a parent-wide key.* A `read:compliance_org_data` or `read:org_audit` key created for all of a parent's linked organizations gets a 404 when `organization_id` names an organization that is not a child of that parent, or a child where the Connectors API is not available.
- *Another kind of key points elsewhere.* Any other key may pass only its own organization's ID in `organization_id`, and a different organization yields a 404.

A key that has no organization of its own must supply `organization_id` on every call, so check that the parameter is present for such a key.

**Symptom: HTTP 400.**

- *Malformed `organization_id`.* The value must be a UUID or an `org_`-prefixed ID. Anything else is rejected.
- *`too_many_connector_requests`.* This endpoint-specific code arrives with status 400 in `error.details.error_code` of the response body.

The general HTTP errors that apply to any API method can also occur.